**Briefing: what data the Claude Academy connector handles**

The Claude Academy connector brings material from Anthropic's learning site, Claude Academy, into Claude. The points below reflect what the connector's listing in the claude.com marketplace states about data.

**Identity.** No account or sign-in is needed. The connector doesn't know who the user is, and it doesn't see the conversation.

**What reaches the connector.** Claude sends it search words, filters, or a page path, and the connector receives those. Separately, the card, which is the interactive view in which some apps display an item, requests the pages, images, and exercise code that it needs.

**Logs.** According to the listing, server logs never record search text, and they never record who the user is.

**One other party.** Where search ranks results by meaning, one of Anthropic's service providers also processes the search words. The statement about logs and the statement about the provider hold together: search text stays out of the server logs, yet in that ranking case the words are handled by a provider as well.

**Exercise input.** Whatever a person types into an exercise isn't saved. The card doesn't send that input to the connector, and it doesn't send it to Claude either.

**More detail.** The listing points readers to academy.claude.com/help/mcp to learn more about the connector.